**Decision guide: does the 1Password connector fit your setup?**

The 1Password connector in the Claude marketplace exists so that people can delegate tasks requiring a login without sharing their passwords. Four questions help establish whether it applies to a given setup.

**Which Claude product will run the task?** The connector links 1Password to Claude Duet, and for now Claude Duet is the only place where it is available. If the work happens in another Claude product, the connector does not apply at present.

**Do you have access to Claude Duet?** Claude Duet is a research preview, and the connector is in early access along with it. Anyone without access can join the waitlist at https://claude.com/product/claude-duet.

**What kind of 1Password account and vault hold the logins?** The stated support covers Individual and Family accounts in the US (1Password.com), and within them the logins kept in the Personal or Private vault. Compare your account type and vault against those conditions.

**Where do you want to maintain passwords?** The connector suits people who already keep their logins in 1Password, since it uses the ones saved there. Adding, updating or editing a password is done a single time in 1Password, and Claude Duet requires no extra copy to be kept current.